**Q: If we plan to go through a staffing agency, will the worker-classification skill in the employment-legal plugin ask anything extra about that setup?**

It will. Anthropic's skill first asks how the company wants to structure the engagement, offering three options: direct contractor, staffing agency temp, or vendor/SOW, which is a company-to-company arrangement. For the staffing agency route there are two follow-ups: who pays the worker, the agency or the company, and who controls day-to-day work.

The remaining questions about the arrangement ask whether there will be a written contract and whether a template is in mind, roughly how long the engagement will last (weeks, months, over a year), and whether the worker will work alongside company employees doing similar work.